**Can Cowork gather everything said about one subject across my apps?**

Yes. In Cowork, the workspace in Claude that connects to your tools, you can ask Claude to pull together all mentions of a project, a person or an issue from your connected sources, such as Slack, Notion and a dashboard. Name the topic and the places to search. A request after a briefing might read:

"What else has been said about headcount planning? Pull from Slack, Notion, and anything on the dashboard related to hiring or team size."

Claude collects those mentions across the sources for you.